Beekeepers log hive inspections in a small app, and its developer wants a Claude agent to act on that data. He has two worries. He doesn't want to hand-build general abilities, and he has one function, a lookup of a hive's inspection history, that exists only in his own code.

In Claude Managed Agents, tools come in two forms, and his design uses both. The built-in toolset supplies tools that ship with the platform. Custom tool definitions let him describe a tool of his own, such as the hive-history lookup. Tool results have a defined wire format, meaning a set structure for the data as it is sent, so the lookup's results should follow that format instead of a layout he makes up.